A help desk supervisor faces a queue of repeat requests, outdated help articles, and outages that take too long to organize. She asks which of these jobs AI agents could take on. monday.com has mapped an IT use case called "From ticket to resolution" with three agents. The Intake & Triage Agent classifies tickets, auto-resolves common requests, and escalates with full context. The Knowledge Agent detects knowledge gaps and drafts new KB (knowledge base) articles. The Incident Agent detects incidents, opens war rooms, and triggers post-mortems. This team is one of four agent teams for common workflows that monday listed in an August 2026 claude.com article, alongside teams for HR, marketing, and the executive office.